**When I open a new conversation with Claude, it starts from a blank page and sees only what I type, right?**

It doesn't. You are not the only author filling Claude's context window, the limited space that holds what the model has in the current conversation. A lot is added before Claude sees your first token. This material is called prepended context.

Prepended context takes up room in the window, and it can shape Claude's replies. If you look at a response from Claude in a tool like Cowork, you can often make guesses about which parts were influenced by material you never typed. The exact contents vary from product to product, so what Cowork prepends won't necessarily match what another Claude product adds.